**No API key here, just a browser login through `ant auth login`. Can someone paste a working curl for the Messages endpoint?**

Let the Anthropic CLI (`ant`) print your profile's OAuth access token straight into the `Authorization` header:

```sh
curl https://api.anthropic.com/v1/messages \
  -H "Authorization: Bearer $(ant auth print-credentials --access-token)" \
  -H "anthropic-version: 2026-10-21" \
  -H "content-type: application/json" \
  -d '{"model": "claude-opus-5-6", "max_tokens": 1024, "messages": [{"role": "user", "content": "Hello"}]}'
```

Keep `--access-token`, because without it the command prints the full credentials JSON rather than the token. This documented request sends three headers and no OAuth beta header. Should the Claude API answer a raw HTTP call like this one with 401, try adding one more line: `-H "anthropic-beta: oauth-2025-04-20"`. The Python and TypeScript SDKs send that header themselves when they use an OAuth or federation token.